**Bootstrap server**

A bootstrap server delivers configuration to Claude Desktop on 3P (a third-party provider), and the organization hosts and runs it. If it's unreachable when the app launches, the app has no inference provider until the server recovers, so it should run across multiple replicas or regions. An organization can instead build its own tool to deliver settings, but it then maintains and versions that tool. When such a tool writes to the local configuration file, users can edit those settings.